Archiving a shared project in Claude leaves its sharing setup intact. For classic projects on Team and Enterprise plans, it neither resets sharing permissions nor removes members. All members, permission levels and project knowledge are preserved, and unarchiving restores everything exactly as it was. Revoking a person's access is a separate step: remove them in the project's sharing settings, either before or after you archive it.